**The `description` of a custom tool under `auto`**

`description` does extra work when a Claude Managed Agents (beta) custom tool has the `auto` permission policy. Under `auto`, the server determines whether to allow a call, deny it or ask you, and for a custom tool it relies on the tool's name and description. The description should therefore say what the tool changes. For a tool named `add_ticket_note`, this wording names the change and limits it to a single ticket:

```json
"name": "add_ticket_note",
"description": "Add an internal note to one support ticket and return the note ID."
```